**Quick cheat sheet, please: which Java methods write extra, undocumented request data for Claude, and which read it back?**

The Anthropic Java SDK has three pairs. The write method is on the builder of a params class, such as `MessageCreateParams`, and the read method is on the object that the builder produces.

- For headers, write with `putAdditionalHeader()` and read with `_additionalHeaders()`.
- For query parameters, write with `putAdditionalQueryParam()` and read with `_additionalQueryParams()`.
- For body properties, write with `putAdditionalBodyProperty()` and read with `_additionalBodyProperties()`.

For security reasons, give the `putAdditional` methods trusted input data only. A value passed to one can replace a value that the client sets, such as a header, and the SDK can send both values if you already set that name on the builder.